Marcus cleared a credential variable in his terminal so that Claude Code would go back to his claude.ai account. The next morning, in a fresh terminal, the old credential was back.

Stopping Claude Code from using a named Anthropic profile or Workload Identity Federation variables has two parts. First, unset the variable in the shell where Claude Code starts. For a named profile:

```bash
unset ANTHROPIC_PROFILE
```

For federation, unsetting either `ANTHROPIC_FEDERATION_RULE_ID` or `ANTHROPIC_ORGANIZATION_ID` is enough, because both must be set for Claude Code to use them:

```bash
unset ANTHROPIC_FEDERATION_RULE_ID
```

Second, remove the variable from any other place that sets it, such as `~/.zshrc` or `~/.claude/settings.json`. Marcus skipped this part. After deleting the line, he restarts Claude Code and runs `/login` to select his claude.ai account.